The variant operations are four calls that every CAD backend in the Claude for Manufacturing plugin must expose for the `design-space-explore` skill. Read parameters lists the model's dimensions and which of them drive geometry. Apply a parameter set regenerates the model against one set of values. Read computed properties returns mass, volume, bounding box and whatever else the tool exposes. Create a variant document makes a new document or named configuration, never the base. Both `parametric-check.md` and `variant-generation.md` are written against this surface.